**Comparison: SaaS review with matter workspaces off and on**

In Anthropic's claude-for-legal repository, the commercial-legal plugin reviews subscription contracts through its saas-msa-review skill. The skill is marked `user-invocable: false`, so a user does not invoke it directly; it is loaded by `/commercial-legal:review` once a SaaS or subscription agreement is detected. The skill tells Claude to look at the `## Matter workspaces` section of the practice-level CLAUDE.md, which determines whether work is organized by individual matter.

| | Workspaces off | Workspaces on |
|---|---|---|
| Setting | `Enabled` is `✗`, the default for in-house users | Enabled |
| Context | Practice-level context | The active matter's `matter.md`, for matter-specific context and overrides |
| Matter machinery | Invisible | In use |

With workspaces off, Claude skips the matter instructions entirely. With workspaces on, three further instructions apply.

First, if no matter is active, Claude asks: "Which matter is this for? Run `/commercial-legal:matter-workspace switch <slug>` or say `practice-level`."

Second, outputs are written to the matter's own folder:

```
~/.claude/plugins/config/claude-for-legal/commercial-legal/matters/<matter-slug>/
```

Third, matters stay separate. Claude is never to read the files of another matter unless the `Cross-matter context` setting is `on`.